Genspark's users invented use cases that nobody at the company had planned for, according to Anthropic's Genspark customer story. A New York real estate analyst produced investor pitch decks in hours, work that used to take weeks of multi-person research, and started winning contracts away from larger firms. CEOs in the Japanese seafood industry used Genspark to analyze domestic demand and source new leads. One customer used Genspark's agent to resign from a job that he found too uncomfortable to quit in person.